Claude Opus 5.6, Opus 5.5 and Opus 5 answer most requests without any fallback safety intervention. Only a narrow set of higher-risk requests is treated differently. Such a request either falls back, meaning that Claude re-runs it on a less capable model in the same conversation, or it is blocked directly. Anthropic confines these interventions to that narrow set so that it can keep supporting everyday work while limiting the risk of misuse.